After hand-editing his Zed shortcuts last week, a computer science student named Tomás tried to let Claude Code add its terminal keybinding. It refused, and he assumed his `//` comments were to blame, so he started deleting them.

The comments can stay. Claude Code's `/terminal-setup` had printed this message:

```text
Your Zed keymap isn't a readable list of keybindings, so it was left unchanged.
```

It means Claude Code read `keymap.json` fine, but the contents don't parse as an array of keybinding blocks, even with `//` comments and trailing commas allowed. Tomás should look for a real syntax error and fix it, or, if the file's top-level value isn't an array, make it one. Then he runs `/terminal-setup` again. Versions before v2.1.247 couldn't parse comments or trailing commas in a Zed keymap at all.